**Q: Two identity providers under one Claude parent org. Possible?**

Normally not. A parent organization, which stores the single sign-on (SSO) settings shared by linked Claude and Claude Console organizations, can be connected to just one Identity Provider (IdP). Every organization linked to that parent must then be managed through the same IdP. One exception exists, and it has two conditions that both need to hold: the parent organization is enrolled in Centralized Management, and it has either a Claude Enterprise organization or an eligible Claude Platform organization. If your parent doesn't meet both conditions, plan on a single IdP for all of the organizations beneath it.